**The Scope rule and its companion on documentation**

Scope is the first rule in Anthropic's sample prompt against overengineering, a tendency of Claude Opus 4.5 and Claude Opus 4.6. It keeps Claude's edits inside the request:

```text
- Scope: Don't add features, refactor code, or make "improvements" beyond what was
asked. A bug fix doesn't need surrounding code cleaned up. A simple feature doesn't need
extra configurability.
```

The next rule, Documentation, leaves untouched code free of new docstrings, comments and type annotations, and it reserves comments for logic that isn't self-evident.